**Worked example: ten minutes in the life of a pending confirmation**

This timeline follows a hypothetical release agent built on Claude Managed Agents with async tools (beta, header `managed-agents-2026-04-01`). With async tools, the agent calls its tools from scripts and keeps working while a call waits on you. Permission policies, which decide whether a call needs your confirmation, apply separately to each call that a script makes.

**10:00.** A script issues three calls: run the deploy script, run the tests, and publish release notes. The deploy and publish calls need confirmation, so neither starts.

**10:01.** The test call goes ahead. Only the code that needs the deploy result has to wait. The agent, its other scripts and this script's remaining calls can all continue, although the server can delay a call.

**10:03.** The reviewer allows the publish call first. It starts while the earlier deploy call is still pending, because allowed calls can start in any order. The notes go out for a release that hasn't shipped.

**10:06.** A second script edits the deploy script, changes the shell's working directory and sets an environment variable. Nothing about the pending confirmation prevents these changes.

**10:10.** The reviewer allows the deploy call. Its input matches what the reviewer read at 10:00, but the file and shell state that it reads date from 10:06. The confirmation covered the input and nothing more.

Across those ten minutes, the pending deploy approval held back exactly one call. The same pattern matters more when money is involved. If an agent asks a person to approve a refund and nothing else blocks the refund itself, the payment can go out before anyone answers.